**Avoiding lockouts when a Console organization requires API keys**

Once keyless sign-in is gone, a developer keeps access to Claude Code through Claude Console only if two conditions both hold: their role lets them create API keys, and the organization has **Allow creating new API keys** enabled on its Security page. People who run `ant auth login`, or who use a Console account to sign in to Claude Desktop, will find those routes closed and must move to an API key. An admin prepares both groups first and only then turns off **Allow signing in to apps without an API key**.